Choosing a model for a car-repair diagnosis helper, Matteo has a scrap file of prices copied from blog posts and old chat messages. Some lines have no date, and two disagree.

Claude Platform keeps the complete price list for Claude models on its Pricing page, at https://platform.claude.com/docs/en/about-claude/pricing, and that page should replace his scrap file.

Prices are quoted per MTok, meaning per million tokens, with separate rates for input and output. Claude Sonnet 5.5, the legacy model his prototype uses, costs $2 / MTok for input and $10 / MTok for output, the same base price as Claude Sonnet 5.6. Claude Opus 5.6 costs $4 and $20, and Claude Haiku 5.5 starts from $0.10 and $0.50. Those are base prices only. The Pricing page has the full list, which also includes batch discounts and prompt caching rates.